Someone who needs a tool that Claude Code doesn't include should connect an MCP server, which is the route for custom tools. Someone who wants to capture a prompt-based workflow and reuse it should write a skill instead. The two choices affect the tool set differently: the server brings in additional tools, while the workflow gets no entry of its own and is executed by the existing tool named `Skill`.